**`toolset_name` and naming rules for the browser use tool**

`toolset_name` is the field on Claude's `tool_use` blocks that tells you which toolset a call belongs to; browser calls carry `"toolset_name": "browser"`. Because of it, a custom tool or a computer toolset member may have the same name as a member of `browser_toolset_20260801`, such as `screenshot`. Two limits apply to a Claude Messages API request: it can contain only one browser toolset entry, and no other entry in `tools` can be named `browser`.